**Code review: onboarding notes for a self-hosted Claude Managed Agents server**

A teammate submitted these notes for developers who will use the `ant` CLI with the team's self-hosted Claude Managed Agents server. The team's identity provider is Microsoft Entra ID.

```text
1. From the top of the extracted archive:
   ./cma-server-admin login https://cma.example.com
2. Make cma-server the default profile. No environment variable needed.
3. Use one terminal for ant, Claude Code and docker compose.
```

**Line 1: a flag is missing.** With Entra ID, the application registered for terminal login uses the redirect URI `http://localhost/callback`. Developers have to add `-listen localhost:0` to the `login` command to go with it.

**Line 2, first half: choose another default.** `cma-server` is the `ant` profile that `login` writes. For anyone who also uses Claude Code, the default must be a different profile, or Claude Code can send that person's token to the Claude API. Recommend passing `--profile cma-server` on the `ant` commands that accept the profile.

**Line 2, second half: the variable is needed.** Passing or activating the profile isn't enough. If `ANTHROPIC_BASE_URL` is unset, `ant` can deliver a request to `api.anthropic.com`, along with whatever keys, secrets, or other data it holds. Add this command:

```bash
export ANTHROPIC_BASE_URL=https://cma.example.com
```

**Line 3: split the terminals.** Claude Code and `docker compose` read `ANTHROPIC_BASE_URL` as well. Neither should run in the terminal where it points at the server, so dedicate that terminal to the server.

**One addition.** Someone may have followed the draft already. Please add a line saying that a worker's environment key must be replaced if the worker sent it to `api.anthropic.com`.